Every access request from a team's sandboxed agents waits for a person, even harmless ones, and the platform lead would like to stop clicking through them all. NVIDIA OpenShell offers auto-approval of policy proposals, the requests agents submit for new network rules, but it is opt-in. According to the OpenShell v0.1.2 policy advisor guide kept in anthropics/claude-quickstarts, the `proposal_approval_mode` setting controls it, and with no setting the mode is `"manual"`.

Reviewers can turn it on fleet-wide at gateway scope:

```
openshell settings set --global proposal_approval_mode auto
```

They can also turn it on for a single sandbox:

```
openshell settings set <name> proposal_approval_mode auto
```

When both are set, gateway scope wins. Even in `auto` mode, any finding from the gateway's prover blocks auto-approval and sends the proposal to a human.